The top users CSV file from the Claude for Government Analytics page lists the same users as the on-screen Top users table, up to 100, and adds each user's ID and account status to the displayed columns. For a list that goes past the top 100, use the Breakdown tab, which is in beta, or the Analytics API. The Analytics API is also how a script reads usage and estimated cost.